**Getting raw frames instead of SDK-rendered video on Windows**

Some Windows video applications need the uncompressed frames themselves and are prepared to draw them on screen without the SDK's help. For that case the Zoom Video SDK for Windows can hand over raw YUV420 frames, leaving rendering to the application. The partner-built Zoom plugin for Claude (in anthropics/knowledge-work-plugins) covers this in its `video-sdk/windows` skill, which treats it as the advanced alternative to the Canvas API, the route it recommends for most use cases. The mechanism is called the Raw Data Pipe.